**The Gate 3 override in rfq-to-quote**

A Gate 3 override is an explicit instruction from the estimator to quote on an estimating model that has not been confirmed. The `rfq-to-quote` skill in the Claude for Manufacturing plugin allows it and distinguishes it from a general request to keep going made before the model was shown. After an override the quote proceeds. The internal sheet records the override and who gave it, and every hour it produced is labelled as resting on an unconfirmed model.